# What MCP clients offer servers in protocol version 2026-07-28

In the Model Context Protocol (MCP), a host application such as Claude.ai or an IDE creates clients, and each client communicates with one server. Clients consume context from servers, and they can also provide features back to them.

Elicitation is a core client feature: it lets a server request specific information from the user during an interaction. Holiday booking shows its use. Once a user has picked a Barcelona package, the travel server asks for final approval with a structured request that summarizes the trip (flights June 15-22, a beachfront hotel, $3,000 in total) and offers fields for seat selection, room type or travel insurance. Further requests may follow as the reservation advances, covering traveler details, special hotel requests or an emergency contact.

The client stands between that server and the user, and it has duties toward the user. It identifies the server that is asking, and it makes clear why the information is needed and how it will be used. The explanation of purpose comes from the request's message, while the schema gives the form its structure and its validation rules. For privacy, the client warns about suspicious requests and lets the user look over form data before sending it.

Two other client features are on their way out. Roots and sampling are deprecated as of version `2026-07-28`, with removal scheduled, and new implementations should use alternatives. For sampling the alternative lies outside MCP altogether: an implementation that needs completions integrates directly with LLM provider APIs, because no protocol-defined replacement exists for obtaining them through the client.